**A seeded Claude Managed Agents session that stays idle**

You created a session with a first message, got no error, and repeated `sessions.retrieve` calls keep reporting `idle`. The event log tells the two possible cases apart. In Python, with `anthropic>=0.118.0` and the `managed-agents-2026-04-01` beta header:

```python
events = client.beta.sessions.events.list(
    session.id, limit=1, betas=["managed-agents-2026-04-01"]
)
dropped = next(iter(events), None) is None
```

If the seeded message is listed, it arrived and you can keep waiting. An empty log means your organization's beta header doesn't yet carry `initial_events`, and the Claude Managed Agents gateway removed the field without failing the request.